**Why does `claude --bg` prompt me for trust when I type it in a new project, yet fail with "Workspace not trusted" when my script runs it?**

The difference is whether Claude Code has somewhere to show the workspace trust dialog. Run from a terminal in the session's own directory, the command displays the dialog for an untrusted directory, and the background session starts as soon as you accept.

Where no dialog can be shown, you get the `Workspace not trusted` error and no session. A script is one such place, and restarting a session from a directory other than its own is another. Run `claude` once in the directory the message names, accept the dialog, and then rerun the script.